# Self-check: does compaction affect your thinking blocks on the Claude API?

Compaction condenses older turns into a summary. "Kept turns" are recent turns that stay word for word alongside that summary. Answer these questions in order to learn what happens to the thinking blocks in those turns.

**1. Is the model one with preserved thinking, and do you send thinking blocks back?** Everything below concerns that case.

**2. What produces the summary?**

*Compaction on demand (beta; you request the summary).* Kept turns can retain their thinking, provided that specific conditions are met. Continue to question 3.

*Compaction at a token threshold (beta; the API compacts at your input-token trigger).* Turns that you reinsert after pausing lose their thinking. You have two ways to handle it. Strip the thinking from those turns in your own code, or let the API do the dropping:

```
prefix_mismatch_behavior: "drop_block"
```

*Your own summarizer.* In this setup you choose the timing, write the summarization call, its prompt and the history rewrite, and send the summary as a message of your own, without any beta header or parameter. Recent turns can stay verbatim, but their thinking fails the prefix check and is not kept. A summarizer of your own is a sound choice when you already run one and it replaces the whole history with the summary, which leaves no kept turns behind.

**3. With compaction on demand, do you keep recent turns or compact in the background?** If you do either, study the conditions for valid thinking before shipping. If you do neither, and simply summarize the whole conversation while the application waits, those conditions do not concern you. They are equally irrelevant when the answer to question 1 was no.